A litigation associate needs a document that is ready for court. His firm keeps its templates in Smarter Drafter, and he would prefer to say what he needs in a sentence instead of locating and filling in a form himself.

The Smarter Drafter MCP, the connection behind the Smarter Drafter plugin in the Claude marketplace, links Claude to the firm's document automation engine, which is the system that assembles documents from templates. Through that link, users can draft client-ready and courtroom-ready documents by natural conversation. The associate starts by describing the document in a prompt. Claude then identifies the matching automation in his Smarter Drafter account and asks for the details needed to complete it, and Smarter Drafter assembles the result.